Personal connectors are the connectors you add to your own claude.ai account, listed at `claude.ai/customize/connectors/yours`. In Claude Tag, which brings Claude into Slack, they apply in one-to-one direct messages (DMs) with Claude. The reason is that a DM runs on your own account. Slack has no connector settings of its own, so these connectors are managed on claude.ai and not inside Slack.